**`clear_tool_uses_20250919` in context editing (beta)**

`clear_tool_uses_20250919` is an edit type of context editing, a Claude API feature. It clears old tool results later in a conversation, including any images inside them. To use it, send `context_management` with an edit of that type, along with the beta header `context-management-2025-06-27`. On models with preserved thinking, it replaces clearing results in the application's own code, which would make the thinking after those results invalid.